An agent has finished a cutting plan for a furniture workshop's order system, and the plan has to reach the shop-floor printer. The developer requested `GET /v1/files/{id}` and got a description of the file, with no plan in it.

That path is the Files API's metadata operation. Contents come from Download, at `GET /v1/files/{id}/content`. The TypeScript SDK's beta method returns a `Response` object:

```ts
const response = await client.beta.files.download(id);
```

The cutting plan is read from that `Response` and passed on to the printer. In Claude Managed Agents, Download is how an application retrieves files the agent wrote to `/mnt/session/outputs/`, so the agent should save the plan there. To see which files a session produced, call `client.beta.files.list({ scope_id, betas: ["managed-agents-2026-04-01"] })` first, with `scope_id` identifying the session, and then download the file by its `id`.